The Tableau plugin for Claude, listed in the Claude marketplace and made by Tableau, includes three Pulse metric tools:

- `list-all-pulse-metric-definitions`
- `list-pulse-metric-definitions-from-definition-ids`
- `list-pulse-metrics-from-metric-definition-id`

Every one of these names starts with `list`. The first two refer to metric definitions, and the third refers to metrics. The second name ends in the plural `ids`, while the third ends in the singular `id`.